Stream-first ordering is a Claude Managed Agents pattern: open the session's SSE (Server-Sent Events) stream, and only then send events. The order matters because the stream carries only events that occur after it opens. It replays neither the current state nor past events. In this TypeScript sketch, `openStream` and `sendMessage` are helper functions that open the SSE connection and send a user message:

```ts
// Correct - open the stream, then send
const stream = await openStream(sessionId);  // opens SSE connection
await sendMessage(sessionId, text);
```